Stopped sandboxes stay on the host in the NVIDIA OpenShell demo for Claude Managed Agents in anthropics/claude-quickstarts, since nothing removes them automatically. A different case does trigger deletion: if the process that holds a sandbox open is killed (the agent shares its user), the sandbox goes to `Error` and `on-work.sh` deletes it along with `/workspace`. Clearing everything else is manual, and it also removes running sandboxes and all their logs. It selects by the `app=shs-openshell` label and passes the names to `openshell sandbox delete`:

```sh
openshell sandbox delete $(openshell sandbox list --selector app=shs-openshell --names)
```